**Session duration on the permission set**

**Session duration** is a setting on the IAM Identity Center permission set used by Claude Desktop on 3P with Amazon Bedrock, and it should be between 8 and 12 hours. It determines how long each set of temporary AWS credentials lasts before the app requests a new set from IAM Identity Center. It has no effect on how often users sign in, which follows the access portal session duration.